Encrypted with the organization's key, but installed unscanned: both describe a plugin on Claude Enterprise once customer-managed encryption keys (CMEK) are in place. In the Plugins API, the key protects a version's files, release notes, version number, display name, description, and component list (its skills and commands, for example). What the organization loses is the setting called skill and plugin security scanning, which is off and can't be switched on, so neither skills nor plugins are scanned at installation.